**Getting the Claude Security scanner onto your PATH**

The shell scanner `claude-security` already comes with the Claude Security plugin for Claude Code, but calling it by name from a terminal takes one setup step: adding it to your `PATH`. That step begins inside Claude Code. Type `/claude-security:install-cli` there, read the output, and carry out the instructions it gives. This applies on Linux and Windows, since macOS and WSL 2 users scan in a Claude Code session instead.